Kofi, a sports journalist, is about to submit his passport to confirm who he is on Claude. Since outside companies take part in the check, he wonders who actually decides what happens to his information and for how long it is held.

For identity verification on Claude, that party is Anthropic. It is the data controller for verification data, which means Anthropic sets the rules for how the data is used and how long it is kept.

The outside companies, Anthropic's fraud prevention partners, are bound by contract. They may use Kofi's data only to provide and support verification and fraud prevention, and they have to protect it with industry-standard security controls. If Kofi wants the full details of how Anthropic handles personal data, its Privacy Policy contains them.